Claude Cowork can produce a clickable HTML prototype assembled from a team's real design system component library. Given a folder holding a flow description, design tokens and the library's CSS, it wires the screens together so a person can click through the flow in a browser. Claude Academy lists this task, titled "Clickable prototype from real components", among its design use cases, estimates about 15 minutes for it, and aims it at early concept testing.